**Q: How do I write "all" or "none" for the tool-result URL sources in `anthropic_beta_bedrock_agent`? Plain strings?**

They are nested attributes rather than strings. In the Anthropic Terraform provider's resource for a Managed Agents agent on Amazon Bedrock, `web_fetch.url_sources.client_tool_results` (custom tools' results) and `web_fetch.url_sources.server_tool_results` (results of `web_search` and `web_fetch`) each express their choice through four optional nested attributes: `all`, `except`, `none` and `only`. The `all` and `none` attributes have no fields of their own, while `except` and `only` hold a `tools` list. These settings determine which results contribute URLs that the `web_fetch` tool may fetch.

```terraform
url_sources = {
  client_tool_results = { all = {} }
  server_tool_results = { none = {} }
}
```